**Q: `ant apply` dropped a `claude-lock.json` in my project. It looks generated, so I was about to add it to `.gitignore`. Is that okay?**

Commit it instead. `claude-lock.json` is where the Anthropic CLI's `ant apply` records the ID of each Claude Managed Agents resource it manages, such as agents, environments and deployments. The next run reads it to update those same resources instead of creating duplicates. With the file in version control, teammates and CI runs work against the resources that you already created.

Location matters as well. The first run writes the lock file in the directory where you run the command, so run it from the repo root. After that, the bare command reconciles every file the lock file already tracks:

```sh
ant apply
```